**I'm on a subscription plan and heard there's a quicker setting in Claude Code. I gather it costs more per token and I'd need usage credits for it. Do I have that right?**

You do. The setting is called fast mode, a high-speed configuration for select Claude models that delivers lower-latency responses at a higher cost per token. In Claude Code there are two ways to use it. It is available on consumption-based plans, and users on subscription plans can use it via usage credits. Because fast mode applies only to select models, check Anthropic's docs, which list the supported models and pricing.